**Q: I keep getting error 2 from `subscribeWithView` when someone joins my Zoom Video SDK session on Windows. What's going wrong?**

Check where you make the call. According to the Windows video-rendering example in the Zoom plugin for Claude (Anthropic's knowledge-work-plugins repository), calling it inside `onUserJoin` returns Error 2 (Internal_Error) because the video is not ready. The example marks this pattern as wrong:

```cpp
void onUserJoin(IZoomVideoSDKUserHelper* helper,
                IVideoSDKVector<IZoomVideoSDKUser*>* userList) override {
    for (int i = 0; i < userList->GetCount(); i++) {
        IZoomVideoSDKUser* user = userList->GetItem(i);
        // This returns Error 2 (Internal_Error) - video not ready!
        user->GetVideoCanvas()->subscribeWithView(hwnd, aspect, resolution);
    }
}
```

The example's fix is to move the subscription to `onUserVideoStatusChanged` and to subscribe only when `user->GetVideoPipe()->getVideoStatus()` returns a status whose `isOn` is true.